**Worked example: finding the image that a Managed Agents session skipped**

A developer sends a message with three content blocks to a beta Managed Agents session on the Claude API: text, then two images given by URL. The agent's reply ignores the second image. Listing events with `GET /v1/sessions/{session_id}/events` returns this `session.error` event (placeholder values in angle brackets):

```json
{
  "type": "session.error",
  "id": "<id of this event>",
  "processed_at": "<date-time>",
  "error": {
    "type": "media_download_failed_error",
    "event_id": "<id of the message event>",
    "content_index": 2,
    "message": "<description>",
    "retry_status": { "type": "retrying" }
  }
}
```

The type `media_download_failed_error` says that the URL of an image or document could not be downloaded, so the agent went on without it. `event_id` is the `id` of the event whose `content` holds the block, and `content_index` is the block's zero-based position there. An index of 2 is the third block, which is the second image. Either field is null when its value is not known.

For this error `retry_status` is always `retrying`: the session keeps running without the content block.

Other causes produce other types. Had the content been unreadable, the type would be `media_processing_failed_error`. Had the block's File no longer existed, or been inaccessible to the session, it would be `file_not_found_error`. An image whose width or height is over the limit yields `image_dimensions_too_large_error`, and that limit is lower on a model request with many images. In each of these cases the agent proceeds without the item, and each of these errors also carries nullable `event_id` and `content_index` fields.